# A mentoring conversation about untagged chat spend

Two engineers were looking at a Usage and Cost Analytics API report grouped by a chat and session tag. These tags appear under `tags.claude_apps`, in the beta reports by project and project tag (header `analytics-usage-cost-2026-08-24`).

**Junior:** The tag is required, yet part of the spend has a `null` value. Is my code broken?

**Senior:** Is it every row, or only some?

**Junior:** Only some. What would it mean if it were all of them?

**Senior:** Then I'd confirm that you group by `tags.claude_apps[<key>]`, that you read from `claude_apps` using the stored spelling of the key, and that the tag is allowed on chats and sessions. With only some rows empty, the result is expected, required tag or not.

**Junior:** What ends up in those rows?

**Senior:** Any chat or session that had no value, and every incognito chat belongs to that group. Usage in a project that had no value for the tag lands there too.

**Junior:** Suppose the chat was tagged first and moved into that project later.

**Senior:** Its usage in that project is still `null`, despite the earlier value.

**Junior:** Anything else?

**Senior:** Four more things. Some apps don't let members set tags. Some usage happened in a project without the project being recorded. An app sometimes doesn't send the tag along with usage from a tagged chat or session. Finally, part of the cost of each claude.ai Research run has no value, even when the chat carries a tag.